A platform engineer commits a new hook and an extra MCP server to a feature branch, then runs a Claude Desktop Code tab session in a worktree, a separate checkout of that branch. The session doesn't pick up either one.

Claude Desktop v2.16120.0 (2026-09-29) changed where worktree sessions look. On Claude Code 2.1.275 or later, they read project settings, hooks and MCP servers from the project folder that the user opened, instead of from the worktree's checked-out branch. Her changes therefore belong in the opened folder's `.claude` config and `.mcp.json`. Where the session runs outside that folder, those files are read-only to it, so she edits them herself in the project folder. With this release, the behavior also covered Windows SSH hosts.